Anthropic-managed storage is the arrangement in which Anthropic keeps encrypted copies of a Claude workspace's prompts and responses. If Anthropic Human Review is switched on for a workspace on this storage, a small, specialized team at Anthropic can review whatever automated safety monitoring finds. The monitoring step itself is automated, with no person seeing the content. Workspaces on Anthropic-managed storage are not on Enterprise Frontier Safeguards (EFS, in beta), where Anthropic Human Review is always off.